**Choosing between a conversation and an agent in the repo**

A one-off question or a back-and-forth conversation belongs in Chat in Claude, which is available on web, mobile and Claude Desktop. Work that requires reading a repository, changing its files and running commands calls for a different shape of tool over the same underlying models. That tool is Claude Code. Developers reach it from a terminal, from the "Code" tab of Claude Desktop, or inside VS Code or a JetBrains IDE (IntelliJ, PyCharm and others) through an extension that keeps the same features.